The batching nudge for Claude Fable 5.1 is a single sentence placed at the end of the current request in an agent loop:

```text
First privately list what you need next; then request every item that doesn't depend on another's result in this one response.
```

It addresses the model's tendency, in coding and computer-use loops where the next calls are implied and not explicitly requested, to issue independent tool calls one per turn. With the nudge, Claude Fable 5.1 is told to group those calls into one response.